**Briefing: the IP Allowlist API beta for Claude organizations**

On Dec 9, 2026, Anthropic announced in the Claude changelog that the IP Allowlist API was available in beta. An IP allowlist is a list of permitted IP addresses, and the beta lets Claude Enterprise and Claude Console organizations manage theirs with the Admin API. The changelog entry was titled "IP Allowlist API is now available in beta" and was tagged for the Enterprise and API account types.

**What it does.** The announcement names two operations. An organization can read its IP allowlist, and it can replace that list. Both operations go through the Admin API.

**Who can use it.** The beta covers two kinds of organization, Claude Enterprise and Claude Console, and it is limited to those that are eligible.

**How stable it is.** Anthropic cautions that the IP Allowlist API may change during the beta.

**Where an organization begins.** The starting point is a read of the list as it currently stands. That read is a GET request to the path below:

```
GET /v1/organizations/ip_allowlist
```

The request is sent with the beta header `admin-ip-allowlist-2026-10-22`. Anthropic points to the IP Allowlist API docs, which show how to make this first read.